A research lab's instrument-data MCP server has an address outside the usual private network blocks. The lab's other servers, already reachable through a Claude Enterprise MCP tunnel, use ordinary private addresses and have never needed an address setting.

The tunnel's proxy has a set of allowed ranges, which by default are the RFC 1918 private ranges. For a route whose address falls outside them, add the narrowest range that covers it to `upstream.allowed_ips`. The setting goes under `gateway.config` in chart values, or in `config/mcp-proxy.yaml` on Docker Compose.

The list replaces the default. If the administrator entered only the instrument server's range, the private ranges would no longer be allowed, and all routes share this setting. He therefore lists the narrowest range for the new server together with the ranges that the lab's other servers use.